A junior developer has deployed a daily check-in bot for Zoom chat, and it fails in two ways. In one setup its API calls return errors, and in another it never hears from Zoom at all.

The rivet-sdk skill in the partner-built Zoom plugin (anthropics/knowledge-work-plugins) names two risks for a Rivet Team Chat standup bot, and they match these symptoms. First, misaligned scopes cause endpoint failures. Scopes are the permissions granted to the app, and this bot calls Team Chat endpoints for channel and member lists, so the developer should compare the scopes with those calls. Second, a wrong port in the Marketplace event subscription prevents callbacks. When no callbacks arrive, the port entered in that subscription is the setting to inspect. The bot in this scenario is built from `ChatbotClient` and `TeamChatClient`.